Some defects in the C# client for the Claude API begin outside its own code. If a real response fails to deserialize or validate against the generated types because of an unknown enum member, a nullability mismatch or a missing "required" field, the fault points at the OpenAPI spec. Faulty retries, SSE parsing, serialization or disposal point instead at the code generator, where one correction repairs all SDKs. The Anthropic C# SDK's CLAUDE.md considers such bugs worth reporting as upstream issues, even if a patch in the repository goes in first.